**The `cli` relevance signal and command names**

`cli`, a field under `relevance.signals` in a plugin's `marketplace.json` entry, lists command names that Claude Code matches exactly against shell commands Claude has run in the session. For each shell command, Claude Code records a single name: the first token left after skipping any leading environment variable assignments and `sudo`. A compound command contributes only the command it starts with. Running `cd infra && terraform plan` therefore records `cd`, and `"cli": ["terraform"]` doesn't match on that command.